Priya has inherited an Android support app whose built-in customer chat misbehaves, and she wants a quick sanity check before spending an afternoon in the debugger. The Zoom plugin in Anthropic's knowledge-work-plugins GitHub repository, kept under `partner-built/zoom-plugin`, has a document for that moment. It is called the Contact Center Android 5-Minute Preflight Runbook, and it lives at `skills/contact-center/android/RUNBOOK.md`. The runbook is meant to be used before deep debugging of a Zoom Contact Center Android integration.

Priya also wonders whether the file has to be present for the skill to be valid. It does not. The runbook describes itself as an operational convention that is recommended, not a required skill file, and the entrypoint of the skill is `SKILL.md`.